Usage counts in the code-modernization plugin (version 1.0.0, for Claude Code) are whole numbers only and can be turned off by a switch. They cover which commands run, how far a system gets, what the plugin runs on (operating system, python status, path problems on Windows) and which kinds of failure happen: python missing, blocked by a permission rule, model errors and the plugin's own script errors. At session start, once per version and machine, the plugin also reports what it runs on. The Telemetry section of its README gives details.